`tools.custom` is the nested schema that describes a custom tool in the `anthropic_beta_bedrock_agent` data source of the Anthropic Terraform provider, which is in public beta. That data source represents a Managed Agents agent on Amazon Bedrock. The schema has four read-only attributes. Three of them are Strings: `name`, `description` and `input_schema`. The fourth, `permission_policy`, is a set of nested attributes that gives the permission policy for the tool.

```text
tools.custom
  description        (String)
  input_schema       (String)
  name               (String)
  permission_policy  (Attributes)
```